After exporting three variables to send Claude Code to Amazon Bedrock through his company's LLM gateway (the proxy it runs between Claude Code and the model provider), Tomás wanted proof that they had taken effect. The `/status` command gives it. He starts `claude` from the same shell where he set the variables and runs `/status`. With the Amazon Bedrock block in place, the **Status** tab shows rows like these:

```text
API provider: Amazon Bedrock
Bedrock base URL: https://llm-gateway.example.com/bedrock
AWS auth skipped
```

On his first try the `Bedrock base URL` row was absent, because he had launched `claude` in a different terminal tab. A missing base URL row means the variable didn't reach the session, so he restarted Claude Code from the shell that held the exports.